Sometimes the Claude for M365 add-in reads attached files on the device instead of uploading them to Anthropic, and no code runs on Anthropic's servers. For a Claude account sign-in, two conditions produce this: the organization's Claude settings are unreadable to the add-in, or they have "Code execution and file creation" switched off. This does not keep attachments private to the device, because attached images and whatever Claude reads from the files are still sent to the deployment's configured model endpoint.